The cost dashboard for a tutoring app charts cache writes and cache reads separately. After the team began sending a refusal's token on retries to a second Claude model, the write line dropped and the read line rose, and an engineer suspected a logging bug.

This is how fallback credit, in beta on the Claude Messages API, shows up in the numbers. Each model has its own prompt cache, so a retry writes the conversation to a new one. When `usage.fallback_credit` on the retry says `redeemed`, the credited tokens have left `cache_creation_input_tokens` and are counted under `cache_read_input_tokens`, billed at the read price. A retry with 100,000 credited tokens looks like this:

```json
{
  "usage": {
    "input_tokens": 32,
    "cache_creation_input_tokens": 0,
    "cache_read_input_tokens": 100000,
    "output_tokens": 264,
    "fallback_credit": { "status": { "type": "redeemed" } }
  }
}
```